An HTTP 400 reply to `DELETE /v1/organizations/users/{user_id}`, the Claude API's beta Remove User call for taking a member out of an organization, is worth checking against `error.details.error_code` in the body. General HTTP errors remain possible on any method, but among the four codes specific to this endpoint, exactly one is paired with status 400: `cannot_remove_last_member`.